**What `/oauth/callback` is for in a Claude Code gateway setup**

An administrator creating an OIDC (OpenID Connect) web application in Okta has to fill in a redirect URI. When the application is meant for developers signing in to use Claude Code through a private gateway on AWS, the value combines the `https` scheme, the gateway's hostname, and the path `/oauth/callback`, giving `https://<gateway-host>/oauth/callback`. An Okta application set up with that URI is one of the prerequisites for the AWS example deployment of Claude apps gateway.